Symptoms, an error, or a failing flow are the three kinds of input that a user is prompted to give when asking the Zoom plugin for Claude to debug a broken Zoom integration. The prompt comes from a front matter field in the skill file:

```yaml
argument-hint: "<symptoms, error, or failing flow>"
```

The user types that description after the slash command, in the position marked `$ARGUMENTS`, so the full invocation takes the form `/debug-zoom $ARGUMENTS`. The skill that carries this hint is named `debug-zoom`.